**Following one thread of a Managed Agents session**

A developer who wants to receive the events of a single thread in a Managed Agents session opens a server-sent event stream on the Claude API. The request is a GET whose path names the session, then the thread, and ends in `/stream`: `GET /v1/sessions/{session_id}/threads/{thread_id}/stream`. This beta operation is called Stream Session Thread Events, and each item it sends is an event from that one thread.